The Nuvemshop Sales & CRO Skills - Automations.app plugin, listed in the Claude marketplace, has 10 skills for Nuvemshop. According to its listing, they cover product variants, mobile checkout, Pix, installments, Brazilian shipping by CEP, coupon profitability, popup opt-ins, cart recovery, Shopping feeds and GA4.